"Delete your Academy data" is a Claude Academy option that erases a learner's Academy records while leaving the Claude account in place. It's reached by clicking the avatar in the top right and choosing Settings. The deletion is permanent and covers enrollments, progress, activity, quiz attempts, and completion badges, and any shared badge links stop working. Nothing on Skilljar, the platform of Anthropic's old course site, is changed by it.